Someone preparing to roll out Claude Enterprise can find a course on that task at Claude Academy. It has lessons on topics such as groups, connectors, spend caps and adoption signals, and it presents a rollout as shaped by five decisions. The full title to look for is "Deploying Claude Enterprise with confidence: The five decisions that shape your rollout".